**Q: We run QuickNode endpoints and I'd like to cap traffic through Claude. I figure it can only set a limit for the whole endpoint, not per method. Correct?**

No, the QuickNode connector for Claude has rate-limit tools at both levels. For the endpoint itself there is `update-endpoint-rate-limits`. For method-level rate limits, which apply to particular methods on an endpoint, there are four tools:

- `list-endpoint-method-rate-limits`
- `create-endpoint-method-rate-limit`
- `update-endpoint-method-rate-limit`
- `delete-endpoint-method-rate-limit`

With those four you can list, create, update and delete method rate limits. The names differ in number: the method-level list tool ends in the plural `rate-limits`, while the method-level create, update and delete tools end in the singular `rate-limit`. QuickNode's Claude marketplace listing says rate limits are configured from natural language.